The test-score delta, baseline versus winner, is what an eval hill-climb on a Claude-powered app reports as its headline. The winner is the version that scored best on the test split, and the codebase is put at that version when the loop ends. Both scores are already on hand from the per-round runs. Improvement on the train split is supporting detail only, and a test delta within noise of zero should be stated plainly with a recommendation not to merge.